Two screens in a restaurant kitchen follow one menu-planning session on Claude Managed Agents. The chef's tablet shows text appearing live, while the wall display updates only when a reply is complete. The developer assumed that switching on live text once covered the whole session.

Event deltas (beta) are opt-in for each stream connection, so the wall display's connection has to pass `event_deltas[]` itself. The parameter is repeated once for every event type to preview:

```text
GET /v1/sessions/{session_id}/events/stream?event_deltas%5B%5D=agent.message&event_deltas%5B%5D=agent.thinking
```

`%5B%5D` is the percent-encoded form of `[]`. Exactly two values are accepted: `agent.message` and `agent.thinking`. Any other value returns a 400 error, and so does a request with more than 100 values. Code that forwards the display's whole list of event types into this parameter would therefore fail if the list held any other type.